Nuvemshop Sales & CRO Skills - Automations.app is a plugin listed in the Claude marketplace on claude.com. It bundles 10 skills for Nuvemshop, and those skills are written in English. Beyond the 10 skills, the listing notes optional guidance for Poptin, meaning that the Poptin material is an extra and not a requirement.